One retrieved article, one object: that is how a developer's own content reaches Claude for citation. The object states where the article came from in a `source` string, names it in a `title` string, holds its words in a `content` array of text blocks, and declares its kind in `type`. Every one of these fields is mandatory. In the Claude API this object is the search result content block, written with `"type": "search_result"`.

```json
{
  "type": "search_result",
  "source": "kb://article-1234",
  "title": "Shipping Times",
  "content": [{"type": "text", "text": "Standard delivery takes five days."}]
}
```